The Memory Stores API and the Claude Console are the two places to review what a `completed` dream produced. Dreams, in research preview for Claude Managed Agents on the Claude API, read a memory store and past sessions and write a separate, reorganized store. That output is an ordinary memory store in the workspace. If the review is unsatisfying, the store can be discarded by deleting it or by archiving it. The inputs are still intact at that point, since a dream never deletes or modifies them.